**`compare.py` on the recorded example run**

The script `compare.py` in Anthropic's `anthropics/single-agent-loop-kit` prints the results of the recorded support-desk example run from its logs. From the directory `examples/support-desk`, run:

```bash
python3 ../../skill/scripts/compare.py example-run/results baseline v1
```

The arguments name the results folder and the two variants: `baseline`, the system as it started, and `v1`, the system after the returns fold.